**The Site Reliability Agent: an incident responder that can write**

In Anthropic's `anthropics/claude-cookbooks` repository on GitHub, the `claude_agent_sdk` folder holds a foundations sequence of recipes for the Claude Agent SDK. Recipe 03, "The Site Reliability Agent," is the step where the sequence moves from read-only observation to read-write remediation. Its notebook is `03_The_site_reliability_agent.ipynb`, and its companion code lives in `site_reliability_agent/`.

The recipe builds an SRE (site reliability engineering) incident response agent. Working autonomously, the agent investigates a production incident, diagnoses the root cause, applies a fix and documents the result. The incident lifecycle is covered end to end, from detection through remediation to post-mortem documentation.

The agent's tools come through the Model Context Protocol (MCP), which connects agents to external systems. An MCP tool server, run as a JSON-RPC subprocess, offers 12+ tools for metrics, infrastructure, diagnostics and documentation. For monitoring, the recipe integrates Prometheus and uses PromQL queries to look at error rates, latency and DB connections. PagerDuty and Confluence integrations are optional production extensions, added through conditional MCP tool registration.

Remediation takes three forms: the agent edits configuration files, restarts Docker services and verifies that its fixes worked. These write operations are validated by safety hooks of the PreToolUse type. The recipe's examples of such validation are pool size ranges and config sanity checks.